**Registering, creating and linking: three jobs, two parties**

Creating the bucket and creating any key fall to the customer, while registering the bucket falls to you, the organization that serves them through Claude Platform. Linking a workspace to the customer comes afterward, and that job is yours too. This division holds whether the customer stores data in Amazon S3 or in Google Cloud Storage. It describes how a customer-held bucket is set up with Enterprise Frontier Safeguards (EFS).